The organization owner handles three of the four steps that make Claude Tag off by default in Slack. In order, the owner turns off Claude Tag read-only mode if it is on, turns off **Enable Claude Tag in Slack** on the **Slack** page of Claude Tag settings in claude.ai, and turns read-only mode on so that people can't turn Claude on by hand. The steps are followed once, after Claude is on in the approved channels, because they switch Claude off in channels in use. The fourth step is an audit; the Claude Tag API is in beta for Claude Enterprise organizations only.